**What actually happens when I run `ant auth login`? Will I have to repeat it before each Claude API call?**

The command starts an OAuth flow, a browser-based sign-in, against the Claude Console:

```bash
ant auth login
```

The credentials that result from the flow are stored locally on your machine. The `ant` CLI then uses those stored credentials when it calls the Claude API, so login is a setup step and a later command such as `ant messages create` draws on what was saved. This flow depends on a browser. Hosts without one need a different sign-in route, and `ant` supports other authentication options, including an API key.